A bookkeeping helper for small bakeries gained a new invoice-lookup tool in the middle of a conversation and promptly lost all its other tools. The developer had sent an update listing only the new one.

That is how Claude Managed Agents defines `sessions.update()`: the `tools` and `mcp_servers` arrays replace the session's existing arrays in full, with no merging. Appending one tool to an `idle` session takes three steps:

1. `GET` the session to read its current list.
2. Add the new tool to that list.
3. `POST` the complete list back.

The list sent back must keep the toolset's `default_config` and `configs`, and each custom tool's `permission_policy`. If those are dropped, the policy reverts to `always_allow` and the web tools come back on. The change is local to this session and creates no new agent version.